**Tagging one call with the current user in Python**

A note-taking app serves many accounts from one Python process, and its developer wants each Claude call labeled with the account that triggered it. OpenTelemetry baggage, key-value pairs sent in the W3C `baggage` header, does the job. An entry named `user.id` sets `user.id` on the request's API spans, the trace records from the Claude API.

```python
from anthropic import Anthropic
from opentelemetry import baggage, context

client = Anthropic()

token = context.attach(baggage.set_baggage("user.id", "4f2a"))
try:
    message = client.messages.create(
        model="claude-opus-5-6",
        max_tokens=1024,
        messages=[{"role": "user", "content": "Hello, Claude"}],
    )
finally:
    context.detach(token)
```

`baggage.set_baggage` sets the entry and `context.attach` applies it, returning a token. The Anthropic SDK call sits inside `try`, and `context.detach(token)` sits in `finally` so that it runs even if the call raises. The W3C baggage propagator must be registered, and the ID should be opaque, because the API drops values that contain an email address.